"Note: Do not remove tests as this could lead to missing functionality" is the kind of line a Claude agent can keep in its `progress.txt` notes on a multi-window task. It echoes a reminder that belongs in the prompt itself, namely that removing or editing tests is unacceptable since functionality could end up missing or buggy. The tests being guarded are ones Claude was asked to create ahead of the work and record in a structured file like `tests.json`, a practice that helps it iterate over the long term.